Which tenant a person belongs to in Claude for Government is determined by the domain of their email address. Without a registered, verified domain, nobody other than the administrator doing the setup is able to sign in, so one such domain is the minimum. Anthropic may already have verified the domain the agency intends to use. In that case the tenant administrator can proceed directly past the part of the tenant setup wizard that covers this, the **Domains** step.